**True or false: five claims about MCP tunnels on Claude Platform**

An MCP tunnel (research preview) connects a workspace to private Model Context Protocol (MCP) servers through a stack of cloudflared and Anthropic's proxy running in your network.

**1. A tunnel made in the Claude Console shows up as a claude.ai connector.** False. Such tunnels serve Claude Managed Agents and the Messages API, once they have an active CA certificate and a connected stack.

**2. The `workspace:manage_tunnels` scope is enough to call the Messages API.** False. Make the request in the tunnel's own workspace with a CLI sign-in token, a Workload Identity Federation token scoped `workspace:inference` or `workspace:developer`, or a Developer API key for that workspace. An organization-scoped Developer API key also works when `anthropic-workspace-id` names that workspace.

**3. Anthropic renews the server certificate.** False. Your organization manages and renews it before expiry. You also secure tunnel tokens and TLS private keys, configure OAuth on each MCP server, restrict network access for the proxy and servers, follow the deployment guidance and report suspected breaches to Anthropic. Tunnel content and traffic are yours too, along with compliance with applicable third-party acceptable-use policies, including Cloudflare's.

**4. Anthropic validates your CA certificate before connecting to your proxy.** True. It also handles tunnel access control and keeps Claude's requests to tunnels owned by your organization.

**5. Cloudflare sees nothing.** False. MCP request and response payloads are unreadable to it, yet it receives the cloudflared host's egress IP address and fingerprint, connection timing and byte-volume, and your `*.tunnel.anthropic.com` subdomain. It acts as a subprocessor for the preview, under an agreement with Anthropic that restricts its use of this telemetry.